**Q: I'm new to tool use with the Claude API. When Claude wants to call one of my tools, what information does it actually hand me?**

You get a `tool_use` content block with four fields. The Claude Cookbook recipe "Using a calculator tool with Claude" (April 3, 2024; Python SDK, model set to `claude-opus-4-1`) printed this one for a division question:

```python
ContentBlockToolUse(id='toolu_01BfnN4LKp7oPRgmRzWeYdBG', input={'expression': '15910385 / 193053'}, name='calculator', type='tool_use')
```

The `type` value `tool_use` marks the block as a tool call. The `name` tells you which tool to run, here `calculator`. The `input` object holds the arguments, in this case the expression to evaluate. The `id` identifies this particular call, and the recipe passes it back as `tool_use_id` when returning the tool's result.